**Briefing: Exact Values That Zoom Phone Integrations Depend On**

Several checks in the Phone troubleshooting guide of the Zoom Plugin, a partner-built Claude plugin in the anthropics/knowledge-work-plugins repository, come down to whether a specific value, format or setting is right. This briefing groups them by feature.

**Smart Embed.** If the event listener for the embedded Zoom Phone iframe hears nothing, the guide asks whether the iframe comes from this address:

```
https://applications.zoom.us
```

It also asks whether approved domains are set in the Zoom Phone Smart Embed app settings, whether `postMessage` origin checks are correct, and whether the code follows the `onZoomPhoneIframeApiReady` sequence.

**URI launches.** A URI launch opens the client through a link, and the scheme is the prefix of that link. When launches are inconsistent, the guide wants the scheme to be one of four valid ones:

```
callto:
tel:
zoomphonecall://
zoomphonesms://
```

Beyond the scheme, the client must be installed and signed in, and platform caveats must be handled. Android is the caveat the guide names: it reports that the docs explicitly note no `zoomphonecall` or `tel` support there, owing to system limitations. A scheme can therefore be on the valid list and still be unsupported on Android.

**Call handling patches.** When a patch request to the call handling API fails, phone numbers should be in the E.164 number format wherever that format is required, and enum and action values should be valid for the current API version. The guide adds two structural checks: the `extensionId` target type must be correct, and the payload subsetting must match the endpoint context.